Raw screen-share data in the Zoom Video SDK for Windows comes through a pipe object, and that pipe is obtained from the share action, the object standing for a particular share stream. The action arrives as the third parameter of this callback:

```cpp
void onUserShareStatusChanged(
    IZoomVideoSDKShareHelper* pShareHelper,
    IZoomVideoSDKUser* pUser,
    IZoomVideoSDKShareAction* pShareAction) override
```

The Zoom plugin's example asks that object for an `IZoomVideoSDKRawDataPipe*` and skips subscribing when the result is null. The call that fetches the pipe is `pShareAction->getSharePipe()`.